**Making edited-history failures predictable on Claude Opus 5.5**

A team testing an agent on Claude Opus 5.5 or Claude Fable 5.1 wants every history edit to surface as a failure. By default that can't be relied on, because the "bound to a different conversation" 400 is only possibly returned on these models. On Vertex and Bedrock, that possibility covers projects and accounts that began using Claude there on August 31, 2026 or later, and older ones might get the error or might not. The setting that makes the 400 certain is `thinking.block_binding.prefix_mismatch_behavior: "error"`, sent under the beta `thinking-binding-controls-2026-08-01`.